An online chess school wants its coaching agents to start with no permissions beyond those granted on purpose. Its administrator has just created the Keycloak client for the school's self-hosted Claude Managed Agents deployment, whose signed workload authorization grants the realm will accept, and sees a list of client scopes that nobody asked for.

On the client's **Client scopes** tab, everything except `basic` has to be removed. The list has a second page that is easy to miss, and it holds two more scopes to remove: `roles` and `web-origins`. The administrator then opens the dedicated scope and turns off **Full scope allowed**.

The MCP server's own scopes are added to this client later, each as optional. Testing touches this cleanup too: in the deployment operator's scope test, the added scope is `roles`, and it must get `invalid_scope`.